**Our team adds new tools to the agent most weeks. For web fetch's `url_sources` filters, does it matter whether we pick `"only"` or `"except"`?**

It matters for each tool you add later. The `url_sources` parameter on the Claude API's web fetch tool decides which results can supply fetchable URLs. Under `"except"`, a tool added to `tools` afterward counts as a source. Under `"only"`, it doesn't count unless you name it.

Both filters list tools as `tool_reference` objects:

```json
"url_sources": {
  "client_tool_results": {
    "type": "except",
    "tools": [{ "type": "tool_reference", "name": "run_code" }]
  }
}
```

Each name has to match a tool in the request's `tools` array: a client tool for `client_tool_results`, or a server tool for `server_tool_results`. Without a match, the request fails with an error. When you remove a tool from `tools`, take it out of the filter too.